# How to block Claude Desktop users at a spend limit with your own message

An organization that sends Claude Desktop requests through an LLM gateway can enforce a budget or spend limit there and have the app display the gateway's wording when someone reaches it. Ahead of that point, the gateway can also show users their limits or warn them in its own words. These steps cover the block itself.

**1. Return HTTP `402`.** When a user hits the limit, respond with status `402` and a Messages API error body that holds your text:

```json
{
  "type": "error",
  "error": {
    "type": "billing_error",
    "message": "You reached your monthly spend limit of $500. Ask your manager for an increase."
  }
}
```

**2. Write a brief message.** Keep `error.message` short and name who can raise the limit. Claude Desktop renders it as plain text, so a URL or email address inside it can't be clicked. If users need a clickable HTTPS link, set `linkUrl` on the `banner`, which is the notice across the top of the app window.

**3. Check the result in both tabs.** The Claude and Code tabs show a **Billing issue** card, with the app's own explanation first and your message below it. In the Claude tab, this card needs Claude Desktop 4.4212.0 or later. Older versions put your message in a **Something went wrong** card that has a **Try again** button.

**4. Lift the block.** Claude Desktop never retries a `402`. After the gateway starts accepting the user's requests again, their next message in the same session goes through.